`easm-review-attack-surface` is a skill included in the Zscaler plugin for Claude. It reviews an organization's external attack surface using EASM, the Zscaler product that covers the attack surface. The skill lists organizations, retrieves findings, and checks for lookalike domains. The findings it retrieves include exposed services, vulnerabilities and misconfigurations.